Reviewing an older setup at a laundromat payment-terminal maker, a developer finds Claude Sonnet 5 doing the coding with Claude Opus 5 on call for guidance, and no record of how Claude Sonnet 5 performs unaided. This is the advisor strategy, in which an executor model does the task and can consult an advisor model, and judging it requires a solo score.

Anthropic's solo score is 77.4%: Claude Sonnet 5 alone at its default effort, over two runs on its SWE-bench Pro subset. That single baseline serves both pairings with the Claude Opus 5 advisor. The default-effort pairing ran on August 7 and 8, 2026, as a run and an exact replication, and the low-effort pairing ran once, on August 8, 2026.

The subset's scores are not comparable to the public leaderboard. The developer should run Claude Sonnet 5 alone on the company's tasks for a matching baseline.